**A teammate says enabling 30-day retention on our eligible-customer workspace will make the errors from covered models go away. Good fix?**

Don't do that. The workspace for end customers who are eligible for zero data retention (ZDR) is the one that must not have 30-day retention.

Until ZDR access is on, a request through that workspace to a model your terms cover returns either a `404` or the `400` error for model-specific data retention requirements. Either response is the expected result at that stage on the Claude API, Claude Platform on AWS, and Claude Models on Google Cloud (Anthropic managed). Leave the retention setting alone, and contact your Anthropic account team if the error continues.